A procurement analyst uses Claude Desktop on his company's third-party (3P) deployment. His chats about three different supplier negotiations are mixed together, and he has been prefixing his messages with vendor names to tell them apart. His administrator has also switched off the Cowork tab, so he assumes there is no way to group conversations.

Projects fits his need. For third-party deployments, Claude Desktop v1.25927.0, released on 2026-08-04, added Projects for organizing Chat conversations. He can create a project for each supplier, start new chats inside the right project, and move his existing chats in. The disabled Cowork tab is no obstacle: the release stated that Projects stays available even when an administrator has turned the Cowork tab off.